Aiko's logistics startup reaches Claude models only through a cloud platform. The company also has a remote connector with a Verified listing, and she wants Claude users to open an account with their Claude login while they add it. She wonders whether the cloud setup is enough to start.

It isn't. Signing in with Claude (beta) for a connector requires a Claude Platform account, meaning a Claude Console organization on the Claude API in which the developer has the Admin role. The Claude Console is at https://platform.claude.com. Developers who use Claude only through a cloud platform need to create a separate organization, and Aiko falls into that group. She creates the organization, makes sure she holds the Admin role in it, and then creates the OAuth app for the sign-in there.